A 58-year-old sales manager lost his job in a restructuring and heard his boss mention wanting younger energy. His attorney wonders whether it is enough that age played some part. According to the ADEA disparate treatment template in the claim-chart skill of Anthropic's claude-for-legal repository, it is not. That template covers age-based claims and is based on *Gross v. FBL Fin. Servs., Inc.*, 557 U.S. 167 (2009).

Its four baseline elements are that the plaintiff is 40 or older, was qualified for the position, suffered an adverse employment action, and can show but-for causation. The template spells out the last one: age was the but-for cause of the adverse action, "not merely a motivating factor." The attorney weighs the boss's remark under that fourth element. Since the templates are a baseline, she confirms them against the governing statute or pattern jury instruction first.